A user attaches or `@`-mentions a file from elsewhere on disk in a local Claude Desktop Code session, and Claude can't read it. The fix is to move the file first, either into the session's folder or into an allowed folder from `allowedWorkspaceFolders`; together these form the working directories. No permission mode lifts the restriction, because Claude's file tools refuse outside reads in all of them. The cause is `blockReadsOutsideWorkingDirectories`, which works with Claude Desktop 1.46388.1+ and Claude Code v2.1.257+.